A real-estate listings startup generates all of its agent's per-tool settings from one helper function. The helper was written for the built-in tools, so it stamps a `type` on every entry and can attach web settings. Now the developer wants to reuse it for a mapping provider's search tool on an outside server.

The helper needs a separate branch. In Claude Managed Agents (beta), tools from a Model Context Protocol (MCP) server are configured in the `configs` array of an `mcp_toolset`, and those entries differ from entries in the built-in agent toolset. They take no `type` field, and the web settings offered for `web_search` and `web_fetch` do not apply to them, even if the MCP tool also searches. Only `name`, `enabled` and `permission_policy` are accepted:

```json
{ "name": "list_issues", "enabled": true }
```

The enclosing toolset keeps its own `"type": "mcp_toolset"`.